**Q: I assume that with the Oneteam connector Claude has to open our document folders one level at a time, and can only read them. Is that how it works?**

Neither assumption matches Oneteam's description. The Oneteam connector lets Claude browse every document folder as a flat, path-labelled list, meaning the folders appear in a single list with each one labelled by its path. The connector can also write: Claude can create knowledge-base pages, and the content for a page can be Markdown or HTML. The document tools include `list_document_folders` and `create_document_page`. Like the connector's other tools, they operate on one organisation that you belong to.